`envHelperArgs`, a string array on a `stdio` entry of `managedMcpServers` in Claude Desktop on 3P, passes arguments in order to the `envHelper` script; unset passes none. An argument cannot be empty or contain a double quote, percent sign or control character. Secrets do not belong there, because arguments are visible in the app log and to other processes on the device. A version that does not know the setting passes nothing, so the script should fail when a needed argument is missing. Bootstrap-delivered values need user approval unless machine-scoped device management set the bootstrap server's address; `trustBootstrapDelivery` overrides that default.

```json
"envHelperArgs": ["--team", "support"]
```